**Store, timezone and currency scoping**

Store, timezone and currency are the three things that each answer is scoped to when Claude is connected through the Triple Whale plugin. The plugin's listing makes this claim and gives its purpose in these words: "so Claude works from the same source of truth your team already trusts." It also states that the answers rest on the user's Triple Whale data.